Finding new prospects that resemble customers already won, and working out who decides on a purchase at a target account, are two tasks that Claude users can hand to the Lusha plugin. The first is called lookalike prospecting and covers both companies and contacts. The second is account research, in which Lusha maps decision makers and the buying committee.